"I thought we turned off hand edits," says a developer at a concert ticketing startup. A repository that her automation never sent now appears among the ones Claude may read from the payments team's Slack channel, and a colleague confirms he put it there in claude.ai.

Nothing malfunctioned. The access comes from a Claude Tag Bundle, which can give Claude access to GitHub repositories wherever it is attached in Slack. Each Bundle has a write access list and a read-only list. Limiting manual changes doesn't freeze either one: people can still edit both in claude.ai, and the later change wins.

Her automation uses the Claude Tag API, in beta for Claude Enterprise organizations only. An update there replaces each list it sends, so sending `read_only_repositories` without his entry removes it. To keep his repository, she reads the current lists and includes it.